**A lock that nobody released**

A lock remains in a cloud sandbox after the command that held it has disappeared. One cause is a command that was ended along with its script and its background processes, with no opportunity to tidy up; partly written files arise the same way. Either the agent ended the script, or the server did because the thread's open scripts passed their shared memory limit. In that second case, Claude Managed Agents with async tools (beta) ends at least one script, possibly not the offender, closes the open calls of each ended script, and the agent receives an error.